After Claude has already called a tool, the follow-up request still defines that tool. Anthropic's Claude Messages API example, a two-request exchange about packing for Lands End, sends the `get_weather` definition in `tools` both times, together with `"model": "claude-opus-5-6"` and `"max_tokens": 4096`. What expands is the conversation: a lone user question becomes the question, the assistant's tool call and the tool's result. Those three entries sit in `messages`, the only field that changes.